**`priority` on `ccr_agent_proxy_rule_created`**

`priority` is a number on the `ccr_agent_proxy_rule_created` activity in the Compliance API feed (`GET /v1/compliance/activities`). It gives the position at which a rule is evaluated among the rules of its Claude Code agent proxy profile, where each rule decides what happens to a session's matching outbound requests. A lower number is evaluated first, and the first matching rule decides the request. A rule with `priority` 10 is therefore checked before a rule with `priority` 20.